**Q: I've written prompts for years and can tell a good one by reading it. Why would I bother with an evaluation workflow for my Claude prompts?**

Reading a prompt and deciding that it looks good is subjective judgment. As the Claude Academy course on Claude with Amazon Bedrock teaches it, you don't know whether a drafted prompt is effective until you evaluate it with some objective methodology.

A prompt evaluation workflow supplies that methodology. You run the prompt through Claude on a set of sample inputs, have a grader score each response, and average the scores. The result is a number for that version of the prompt. When you edit the prompt and run the evaluation again, the new number shows whether the edit helped.